The preconfigured dev container, any container or VM, and the sandbox runtime (a beta research preview) are the starting points for letting Claude Code work unattended. They apply to both unattended setups: `--dangerously-skip-permissions`, where Claude acts without asking first, and auto mode, where a classifier reviews actions in place of the prompt. Each puts the whole Claude Code process inside the boundary, including file tools, MCP servers, and hooks.